A Claude plugin marketplace entry with a `{"source":"command"}` source fails validation unless its name has been explicitly allowed. Once allowed, the plugin is not subject to the I5 SHA rule and is left out of step 30, which clones external plugins. Invariant I9 still constrains it: `source.command` may only be plain words separated by spaces, drawn from this character class:

```
[A-Za-z0-9._/=:-]
```

The allowlist is the `command-exempt` input of the `validate-plugins` action in anthropics/claude-plugins-community.